**Q: Half my team is on Macs and loves Safari. We're embedding Zoom meetings in our web app, so what are they going to be missing?**

A: For the Zoom Meeting SDK for Web, the browser-support reference in the Zoom plugin for Claude (anthropics/knowledge-work-plugins) names three Safari limitations. Safari has no virtual background support and no tab audio sharing, and sending a screen share is limited to Safari 17+ on macOS Sonoma. That last limit needs a qualifier. The SDK can be used in Client View or Component View, and the reference's screen sharing recommendations attach the Safari 17+ and macOS Sonoma requirement to Client View. Component View, they say, works on earlier Safari versions.